**Subagents that couldn't spawn subagents in Claude Code v2.1.217 and v2.1.218**

On Claude Code v2.1.217 and v2.1.218, only a single layer of subagents was allowed under the main conversation out of the box, which left a subagent unable to start one of its own. Users of those versions got nesting by raising `CLAUDE_CODE_MAX_SUBAGENT_SPAWN_DEPTH` above its default of 1, for example as shown here. The step became unnecessary with v2.1.219, which moved the default up to 3.

```bash
export CLAUDE_CODE_MAX_SUBAGENT_SPAWN_DEPTH="3"
claude
```